Jun inherits an MCP server for a bike rental shop from a colleague who has moved teams. Before changing anything, he wants to know what tools it offers Claude, what they return and what the server reports when something goes wrong. His first plan is to add print statements throughout the code.

The MCP Inspector, a testing tool from the maintainers of MCP, answers those questions directly. Once it is connected to the server, Jun can do four things:

- list the MCP server's tools
- call any tool with inputs he chooses
- read exactly what the server sends back
- see the server's log, which helps when a call fails

He connects by giving the Inspector the command that starts the server. For a Python server, that is `npx @modelcontextprotocol/inspector python path/to/server.py`.